A personal API key on Claude Platform responds differently to two kinds of removal of its user. Removal from a workspace, one of the organization's divisions of API usage, makes the key stop working in that workspace shortly afterward. Removal from the whole organization goes further and archives the key. Archived keys are not restored, so a user who is re-invited to the organization needs to create new keys.